**The Interior Design AI plugin for Claude just runs my brief through an AI image generator, right?**

No, not by the plugin's own account. The Claude marketplace listing for Interior Design AI states: "Room plans composed without a generative media model." A generative media model is the kind of system that synthesizes media such as images, and the listing says none is used to compose the plans. What the plugin says it delivers from a room brief is a finished top-down furniture plan with a style palette, created with MegaScenes and saved in your MegaScenes library.